Working from a hotel, freelance developer Noor can't get Claude Code to reach Sentry's MCP server, a hosted service that supplies Claude with extra tools over HTTP. She doesn't know whether to blame her configuration or the guest Wi-Fi.

A direct request settles whether the URL is reachable from her machine. She runs `curl -I` against the server's address:

```bash
curl -I https://mcp.sentry.dev/mcp
```

If nothing comes back, the URL or the network needs checking. A `404`, `405`, `401` or `403` shows that the server is up.

PowerShell needs one change. There, `curl` is an alias for `Invoke-WebRequest`, so she types `curl.exe` to send the request through the real curl binary:

```powershell
curl.exe -I https://mcp.sentry.dev/mcp
```